**Q: I'm setting up the valuation half of a comps sheet with Anthropic's comps-analysis skill. Which columns does it start with?**

The comps-analysis skill, part of the market-researcher plugin in Anthropic's financial-services GitHub repository, tells Claude to begin the valuation section of a comparable company analysis with six core columns. Company comes first, listed in the same order as the operating section. Market Cap gives the current market valuation, and Enterprise Value (EV) is Market Cap ± Net Debt/Cash. The last three columns are multiples. EV/Revenue shows how much the market pays per dollar of sales, EV/EBITDA shows how much it pays per dollar of earnings (EBITDA being earnings before interest, tax, depreciation and amortization), and the P/E Ratio is price relative to net earnings.